**What `memories.delete()` removes and what it leaves**

Calling `client.beta.memory_stores.memories.delete()` in the Python SDK takes one memory out of a Claude Managed Agents memory store, the beta feature for cross-session agent memory. The call needs the memory's ID and the `memory_store_id`. It leaves the memory's versions alone: these are the immutable `memver_...` snapshots written on each mutation, and they stay in the store under its usual retention rules. Here `mem` is the memory to remove and `store` is the store that holds it.

```python
client.beta.memory_stores.memories.delete(
    mem.id,
    memory_store_id=store.id,
)
```